**A1 Lane: A Social Publishing Plugin in the Claude Marketplace**

A1 Lane is a plugin for drafting, scheduling and publishing social posts and videos. It is listed in the Claude marketplace at claude.com/marketplace/plugins/a1-lane. A destination is one of the places that a post is sent to, and A1 Lane's listing says that the plugin provides a delivery receipt for every destination.

The plugin is a bundle of three kinds of parts. The first is the A1 Lane MCP server, where MCP stands for Model Context Protocol; this server is hosted. Workflow skills are the second part, and slash commands are the third.

According to the listing, A1 Lane "works today" with eight services that are named without any condition: YouTube, X, Pinterest, Threads, Bluesky, Mastodon, Discord and Telegram. Three more services appear in the same list, each tied to a particular kind of account. On Instagram, the plugin works with professional accounts. On Facebook, it works with Pages that the user manages. On LinkedIn, it works with personal profiles, and the listing marks that entry "limited."

TikTok has a different status. The listing does not place it among the services that work, and says only that "TikTok is in review."